**As far as I know, the logger on Anthropic's TypeScript client has nothing to do with the part that looks up AWS credentials. Is that still so?**

That view is out of date for Bedrock. On 2026-06-30, version 0.6.0 of the AWS SDK package in Anthropic's TypeScript SDK repository (`packages/aws-sdk` in `anthropic-sdk-typescript`) added a Bedrock feature that passed the client logger to the AWS credential provider chain, the mechanism that supplies AWS credentials. The change was scoped to Bedrock and was the sole feature listed for 0.6.0. If your installed version is 0.5.0 (2026-06-18) or older, it predates this handoff of the logger.